**I remember that skills shouldn't say "you should." Is that a real rule in skill-creator?**

Yes. The skill-creator guide in the plugin-dev plugin (anthropics/claude-plugins-official) says to write the entire skill in imperative/infinitive form, meaning verb-first instructions, and not in second person. The language should be objective and instructional. Its example is to write "To accomplish X, do Y" rather than "You should do X" or "If you need to do X".

The reason given is that this style maintains consistency and clarity for AI consumption. The rule appears in Step 4, editing the skill, under the part about updating SKILL.md, the required file that holds a skill's metadata and instructions.